Anthropic's financial services plugins are a starting point for the steps of an overnight earnings workflow, according to Anthropic's guide "The AI investment firm." In that workflow, a scheduled agent reads the earnings release, transcript and filings through connectors, compares the results with consensus and with the team's model, updates the model and drafts a first-take note for the analyst.